**Q: Any real numbers on pasting a CSV into the prompt versus using the Files API with code execution?**

Yes. The Claude Cookbook guide "Cost Optimization on the Claude API" (August 9, 2026), which used Opus as its default model, asked for one total from a 5,000-row claims ledger in two ways. Pasting the CSV into context used 135,201 input tokens and 256 output tokens and cost $0.6824. Uploading it through the Files API and querying it with the code execution tool, where Claude ran pandas in a sandbox, used 19,764 input and 1,790 output tokens and cost $0.1436. That was 79% cheaper. The comparison counted tokens only and left out sandbox container time, which code execution bills at an hourly rate beyond a free monthly allowance.